# Runbook: two Claude API trims that need a stopwatch

Prompt audits and context editing both count as trimming input for latency, and both can work against the goal. Follow these procedures before keeping either.

## Procedure A: auditing older prompt text

Use this when instructions, skills or tool descriptions were written for older models.

1. Run the `prompt-audit` subcommand of the `claude-api` skill.
2. Read the diff without expecting it to shrink everything. Where a tool was under-described, the audit can lengthen it.
3. Time the diff as you would any other change, and run the eval.

## Procedure B: clearing old turns

Use this when a conversation on the Claude API has grown long. Context editing removes older content on the server.

1. If the application uses a message thread, check how context editing works with threads first.
2. Plan for the cache to restart at the point of every clear.
3. Make each clear large enough that the restart is worth paying for.
4. Test recall on the eval, with questions that depend on early turns.

## Other trims in the same family

Deleting prompt parts that the task never uses and sending images at the resolution the task needs are also trims. Like the two above, they can add a call or tokens elsewhere, so the eval chooses which remain.

## Reporting the result

Quote only seconds that were measured on this application. An expectation for a lever says which way the wait should move, while the amount varies with the model, the workload, traffic load, time of day and the network.